Three people on a bookkeeping team ask Claude Code different things on the same morning. One wants ideas for shrinking a crowded ledger, one wants to see what is already configured, and one wants an outdated setting removed.

The `tres-rollup-rules` skill in the TRES Finance plugin routes each request differently. A request to suggest, create or propose rollup rules (rules that merge repetitive sub-transactions into daily or monthly entries) runs the main flow, Steps 0–6. The skill calls this "data-driven discovery": Claude finds candidates from the data, validates each against real transactions, then presents and creates them.

"Show my rollup rules" goes to Section A, which lists the existing rules and then stops. "Delete a rollup rule" goes to Section C, a separate section for deleting rules.